Rotation replaces revocation for one kind of MCP tunnel credential in Claude Enterprise. If that credential might have been copied, an Owner rotates it and gets in touch with your Anthropic account team. Expect a disconnect: any tunnel client relying on the credential drops off when it's rotated. The credential in question is the **Beta token** of a research preview tunnel, and rotating is the answer because this token has no **Revoke** action.